**After an interrupt, my UI hangs waiting for the finished agent message on a thread stream. I assumed every preview ends with a final event. What am I missing?**

A preview doesn't always end that way. With `event_deltas[]` set on the Claude API's beta Stream Session Thread Events endpoint (`GET /v1/sessions/{session_id}/threads/{thread_id}/stream`), the connection receives previews (`event_start`, `event_delta`) of events that are still being produced. If the model request ends early, whether from an error or an interrupt, it produces no final event at all. Its terminal `span.model_request_end` event is what closes the preview.

Your client therefore has two endings to handle: the final event with the complete content, and `span.model_request_end` for a request that stopped early.